A retired bus driver has had blood drawn several times over the years, and he keeps the printouts in a kitchen drawer. He wants to know whether a number he was told to watch is climbing or falling, and whether it sits inside what his own lab calls normal.

Bloodwork, a plugin listed in the Claude marketplace, brings a person's blood test results into Claude. Its listing names three things it shows: every value against the lab's own range, how each value moved over time, and the reference for any marker, meaning one measured item in a blood test.

His questions match those parts. The lab's own range tells him where a result falls, and the movement over time shows its direction. To get it, he uses the "Add to Claude" link on the listing at claude.com/marketplace/plugins/bloodwork.